On-demand compaction and threshold compaction differ in what the summarizer sees on the Claude API. In on-demand compaction (beta `compact-2026-09-04`), the summarizer's input is the whole conversation with earlier thinking included, and supplying custom `instructions`, which replace the server's summarization prompt, does not change that. Threshold compaction with custom instructions, on models with preserved thinking, omits earlier thinking from what gets summarized.